**An observation explained: replaying Sonnet 5.5 and Haiku 5.5 thinking to Opus 5.5**

Escalation is a common routing pattern: a conversation starts on a smaller Claude model and moves up when the task gets harder. On the Claude API, Claude Opus 5.5 reads `thinking` blocks from Claude Sonnet 5.5 and Claude Haiku 5.5, so the earlier reasoning can travel with the conversation. The open question is whether the prefix check, the preserved-thinking rule that content before a block must be unchanged, still applies to a block made by a different model.

On 2026-10-14 this was observed directly. A Claude Sonnet 5.5 or Claude Haiku 5.5 block was replayed to Claude Opus 5.5 under two conditions:

- With the history unchanged, the result was `[]`, meaning nothing was reported.
- After an edit to the first user message, the block was dropped as `prefix_binding_mismatch`.

A model that reads another model's block also runs the prefix check on it. An edit made before the escalation is therefore still an edit afterward, and the upgrade does not wipe it away.

This affects how a break near a switch should be read. A switch produces findings of two shapes: routing to a model unable to read the thinking, or an edit to earlier content that the switch set off. Only the edit counts as a harness bug. In the escalation above the reading model could use the blocks, so the drop came from changed history.

Moves in the other direction are harder to audit, since a downgrade can mask an edit until a later turn. Measure every turn of a mixed-model conversation, not merely the one where the model changed.